Tomasz runs a small landscaping business and has built a skill that drafts job quotes. He wants to check that Claude reaches for it on the right requests and leaves it alone on the wrong ones, but he has no test material yet.

The skill-creator skill, part of Anthropic's claude-plugins-official repository on GitHub, starts its description optimization by producing that material. Step 1 is to create 20 trigger eval queries, which are sample user prompts labeled with the expected outcome. Of these, 8-10 should trigger the skill and 8-10 should not. The set is saved as a JSON array in which each object has a `query` string and a `should_trigger` boolean:

```json
[
  {"query": "the user prompt", "should_trigger": true},
  {"query": "another prompt", "should_trigger": false}
]
```

The mix covers both of Tomasz's concerns: requests the skill should handle and requests it should skip.